`id` values, not timestamps, are the reliable way to detect new entries in `GET /v1/organizations/plugins`, the list endpoint of the Plugins API for Claude Enterprise organizations. Keep the IDs from an earlier listing, fetch the full list again, and treat any ID that was missing before as new. The `created_at[gt]` filter is unsuitable for this job, because a plugin might join the list carrying a `created_at` that predates your last call.